Priya, a contractor wiring a clinic's booking site to video calls, has been handed three blog posts that disagree about which web addresses her code should call. She wants one list she can trust.

The partner-built Zoom plugin in Anthropic's GitHub repository anthropics/knowledge-work-plugins carries such a list. The plugin helps Claude plan, build and debug Zoom integrations, and its Zoom Meetings API reference is at:

```
partner-built/zoom-plugin/skills/rest-api/references/meetings.md
```

The file calls itself the "authoritative endpoint inventory for Meetings." It makes that claim because it mirrors the official Zoom API Hub OpenAPI document for this product area, and its methods and paths are generated from that document's `paths` object. Priya can open the file, find the table for the tag she needs, and read off the method, endpoint, summary and operation ID.